**PHP SDK: dedicated memory class for Claude, yes or no?**

Anthropic's PHP example for Claude's memory tool uses a general-purpose class instead. You write the handler as a closure, and the SDK's generic `BetaRunnableTool` wraps it. Go and Ruby have no memory helper at all, so their examples run the tool-use loop by hand.

All three examples route requests the same way. The store reads the `command` field from the `input` of Claude's `tool_use` block and selects the operation from it:

```json
{"command": "view", "path": "/memories"}
```

Those example stores are in-memory and skip path validation, so replace them with your own storage and reject paths outside `/memories` before going to production.